**Q: I came across something called D&B Digital Audiences in the Claude marketplace. What is it, and who is it meant for?**

D&B Digital Audiences is a plugin from Dun & Bradstreet, listed in the Claude marketplace under the tagline "Discover the Right Audiences Faster." Its intended users are marketers and media teams. According to the listing, the plugin lets those teams discover and explore audience segments directly within Claude, so the search happens inside Claude itself. Dun & Bradstreet says the segments come from its own data and from its data partners, and that users can look for both business and consumer audiences.